While tidying her configuration, a freelance web developer asks Claude to edit the file that holds her Claude Code login. Claude's attempt to write to it is turned down, and she wonders if something is broken.

Nothing is broken. Claude Code 2.1.326 changed Claude's file tools so that they refuse to write to Claude Code's own sign-in files, and `.credentials.json` is one such file. That refusal covers writes made through the file tools.

Going through the shell meets a different check. In the same release, the Bash permission check was changed to ask before more commands reach Claude Code's sign-in files. If Claude tries a shell command that touches one of them, she may see a permission prompt where earlier versions let the command through.